**Q: In the first Building blocks demo from `anthropics/cwc-workshops`, the CSV gets pasted into the prompt so Claude can read it, right?**

No, the file never passes through the prompt. `01_code_execution.py` combines code execution with the Files API. It uploads a week of stop events as a CSV, mounts the file in Anthropic's sandbox and asks a question in English. Claude writes the analysis code, Anthropic runs it, and you get the output along with a short answer.

```bash
python 01_code_execution.py
```

In the printout, look for the code Claude wrote (marked `>>>`), then what that code printed, then the `container` id on the last line. To experiment, change `QUESTION` and ask something else about the same file.